On Monday, a freelance illustrator tells an agency that she can no longer open the campaign brief she was invited to last week. The brief is a Claude artifact, and the agency's Owner recalls switching off Email invitations outside your organization on Friday. That explains it. In a Claude Team or Enterprise organization, turning this setting off blocks access for outside people who were already invited.

The fix is to turn it back on in Organization settings > Artifacts. The illustrator had accepted her invitation, and accepted invitations aren't deleted when the setting is off. A copywriter who never accepted his is on a clock, though: pending invitations still expire 30 days after they were sent, even while the setting is off.